Three things contribute to the `anthropic-beta` header when the Anthropic Terraform provider (public beta) reads a Bundle's Slack attachments through `anthropic_beta_claude_tag_bundle_targets`. One is the fixed value `experimental-claude-tag-2026-10-21`, which is always sent, so a configuration has no need to list it. Another is the `betas` setting of the provider itself. Any further values for this one data source come from its own optional List of String argument, also named `betas`.

```hcl
data "anthropic_beta_claude_tag_bundle_targets" "extra_header_values" {
  bundle_id = "capp_..."
  betas     = ["..."] # added to the anthropic-beta header
}
```